A case set for a Claude API eval may run to hundreds of items, too many to read inline. In its basic form, a label review has a strong model read the cases, the rubric and a few graded transcripts, and report where a reasonable person would disagree with a label. The scaled-up version of that review is the tier-3 auditor in the eval health checklist.